**Q: I figured MCP roots were purely a permissions thing. Do they help with anything else, like how quickly a file gets found?**

They do. Roots in the Model Context Protocol (MCP) grant a server access to specific files and folders on the local machine, and that also focuses the search. Claude only looks in the approved directories, which makes file discovery faster. A file system can be complex, with files scattered across many directories, and roots narrow down where Claude has to look. In Claude Academy's video conversion example, Claude calls `list_roots` to see the directories it can access and then calls `read_dir` on those directories to find the file.